**Feasibility assessment: a reporting tool for one linked Console organization**

*Context.* The tool will call the Claude Compliance API for a Claude Console organization linked under a Claude Enterprise parent. That organization accepted the Enterprise Frontier Safeguards (EFS) and Enterprise Data Controls terms, which enabled the Compliance API and activity recording for it alone. The parent and sibling organizations were unaffected, and the parent's Compliance API is currently off.

*Stability.* The organization cannot disable the API itself. Its **Compliance API** toggle at `platform.claude.com/data-controls/compliance` is locked on.

*Buildable today*, provided the credential is restricted to this organization:

| Requested view | Endpoint |
| --- | --- |
| Activity Feed, with Access Transparency events | `GET /v1/compliance/activities` |
| Transparency log | under `/v1/compliance/transparency_log/` |
| Safety Cases and Safety Notices | under `/v1/compliance/review/cases` and `/v1/compliance/review/notices` |
| Flagged messages (access token instead of a key) | `GET /v1/compliance/review/items/{item_id}` |

*Blocked today.* Every other endpoint returns an error, which rules out views of users, groups, roles, chats, files and projects. The tool should report the two failures differently. A Console Admin API key receives 403 because those scopes cannot be placed on it. A key that has the scopes receives 400 "Compliance API not enabled", so creating another key with those scopes will not help.

*Dependency on the parent.* Should the parent enable the Compliance API, recording starts across all linked organizations. A key for the parent organization could then read this organization's activities, the ones recorded before that date included. Stakeholders should know this before assuming that the current history stays visible only to this organization's own credentials.